Nadia maintains an open-source library and wants contributors' Claude Code sessions to skip approval stops, so she tried adding the option to the repository's `.claude/settings.json`. It changed nothing. At her day job she has the opposite problem: she wrote `false` in her own settings, and calls are still refused without a prompt.

Both results come from the scope of `permissions.denyInsteadOfPrompting`, the Claude Code setting (v2.1.319 or later) that denies calls that would otherwise prompt. It can be set only in user settings (`~/.claude/settings.json`), managed settings deployed by an organization, or `--settings`. A repository can't set it for anyone, so each contributor opts in personally, for example:

```bash
claude --settings '{"permissions":{"denyInsteadOfPrompting":true}}'
```

The value `false` is the same as unset. If another of those three places sets `true`, such as her employer's managed settings, calls are still denied.